**Q: My lead estimated the computer use upgrade for Claude Opus 5.5 as a one-line edit to the tool type. Is that realistic?**

It's too low. Going from `computer_20251124` to the computer toolset (`computer_toolset_20260801`) for Claude Opus 5.5 is a breaking change in two places. In the request, the entry loses its `name` and its display dimensions, and the beta header is no longer needed. In the agent loop, the action arrives as the `tool_use` block's `name` rather than `input.action`, several calls often come in one turn, and each `tool_result` must echo `"toolset_name": "computer"`. You can test all of this on Claude Opus 5, which accepts both forms, before switching models. On the Claude API and Google Cloud, Claude Opus 5.5 returns a 400 for the earlier tool; Amazon Bedrock still accepts it.